Fatima's Model Context Protocol (MCP) booking server sometimes has to ask the user a follow-up question. One client never said it could handle such questions, and she is tempted to try anyway, since the same client managed it on an earlier request.

SEP-2575 ("Make MCP Stateless", Final, created 2025-06-18) forbids that guess. A server MUST NOT rely on capabilities the client has not declared. Clients declare them on every request in `io.modelcontextprotocol/clientCapabilities` inside `_meta`, and servers MUST NOT infer them from prior requests. When processing a request requires a capability missing from `clientCapabilities`, the server MUST return a JSON-RPC error specifying the missing capabilities. On HTTP the status code MUST be `400 Bad Request`. Fatima should check the declared capabilities of the current request and return that error, code `-32021`, when one is absent.

For authoritative requirements, the current MCP specification supersedes this historical record.